Checking whether a restaurant has reservations available, and booking a table on Yelp, are two things a Claude user can do after adding the Yelp plugin from the Claude marketplace. Both are limited to supported restaurants. In the words of the plugin's listing, "For supported restaurants, you can check reservation availability and book a table on Yelp."